**My `narrative.md` has grown to one paragraph per round because I append after every eval run. Isn't it meant to be a log?**

It isn't. In the `/claude-api hillclimb` loop, which iterates on a Claude app against a fixed eval, `narrative.md` is overwritten wholesale after each round is scored. The file is a snapshot of the story so far, not an append-only log.

After a rewrite it holds two things in a fixed order. The current status table, with one row per round, goes on top. Beneath it comes the single short paragraph that says which variant is winning and why. Replace your stack of paragraphs with that layout, and rewrite it again once the next round is scored.